Shows at a podcast network launch, change titles and get canceled, and producers move between them weekly. An operations assistant mirrors all of it by hand in the network's Claude Enterprise organization, and a developer wants the scheduling app to do it instead.

The Admin API's group endpoints handle this. An Enterprise Admin API key with the `write:rbac_groups` scope can create a group for a new show, rename it, delete it, and add or remove its members. Taking a producer off a show is one call:

```
DELETE /v1/organizations/rbac_groups/{rbac_group_id}/members/{user_id}
```

The app has to skip one kind of group. A group with `source_type: "scim"` was provisioned by the network's identity provider, which owns its name and its membership, so the API cannot change either. Group endpoints exist only for Claude Enterprise organizations, not for Claude Console ones.